A game studio has standardized on Claude Sonnet 4.6 and wants it to click through a level editor. The developer found an example that declares `computer_toolset_20260801` with no beta header and plans to copy it unchanged.

That example doesn't apply to this model. Claude Sonnet 4.6 supports the computer use tool only through the earlier `computer_20251124` version, and so do Claude Opus 4.7, Claude Opus 4.6, and Claude Opus 4.5. This version requires a beta header. Computer use has two beta headers for its earlier tool versions, `computer-use-2025-11-24` and `computer-use-2025-01-24`. Staying on `claude-sonnet-4-6` means declaring `computer_20251124` and sending its beta header. Alternatively, the studio can move to a model that works with the toolset, such as Claude Opus 5.6, where the request needs no beta header.